An agent that says it is "waiting" and then ends its turn stays stalled until a new user message arrives. This sometimes happened in host applications with a deep research tool exposed over the Model Context Protocol (MCP) as separate `create` and `get` tools: the agent made one `get` call and stopped. Because the time of retrieval was then unpredictable, the server had trouble deciding when a result should expire. The observation comes from SEP-1686 (Tasks), created 2025-10-20, the historical record of the experimental tasks feature in the `2025-11-25` specification.